# Decision Guide: Which Zoom API Should Post the Message?

This guide follows the decision checklist in the team-chat skill of the Zoom plugin, a partner-built Claude plugin in Anthropic's knowledge-work-plugins repository on GitHub. According to the skill, a Zoom Team Chat integration commonly runs on one of two auth models, and each belongs to one API. User OAuth (authorization code) goes with the user-level Team Chat API, and client credentials go with the bot-level Chatbot API.

**Does the integration need to post to a channel "as a bot" and handle slash command interactions?**

If so, the checklist points to the Chatbot API. Authenticate with client credentials, the model that the skill gives for messages and actions that should appear as a bot. The typical call for sending a bot message is:

```
POST /v2/im/chat/messages
```

**Does the integration need to post "as the user" and respect the user's channel membership?**

In that case the checklist points to the Team Chat API, which means User OAuth with the authorization code flow.

**Is Server-to-Server OAuth under consideration for the bot?**

Rule it out. Among its common pitfalls, the skill warns that Server-to-Server OAuth is not a fit for Zoom Team Chat chatbot features. A project that lands on the bot branch of the checklist uses the Chatbot API and client credentials.

**Summary of the branches**

- Bot identity with slash command interactions: Chatbot API, client credentials.
- User identity within the user's channel membership: Team Chat API, User OAuth (authorization code).
- Chatbot features on Server-to-Server OAuth: not a fit.